`enabledPlugins`, the Claude Code settings key that names plugins to enable, is also where a bundle of plugins with dependencies is rolled out. The entry to add is the bundle plugin itself, written in the usual `plugin-name@marketplace-name` form, where the marketplace is the catalog that lists the plugin. In this example, `team-bundle` stands for the bundle plugin's name:

```json
{
  "enabledPlugins": {
    "team-bundle@your-marketplace": true
  }
}
```